Troubleshooting a 3D printer rarely takes one message. An owner describes a failed print, tries a fix, reports a new symptom, mentions a filament change from last week, and twenty turns later the cause depends on something said near the start. The manufacturer's developer wonders whether these hard cases need a different model from the one answering simple shipping questions.

On the Claude API, Claude Opus 5.6 covers them. It suits even the most complex customer support scenarios, meaning those that call for deep reasoning across long, multistep conversations. It is also the recommended first choice for a support agent in general, because it balances cost, accuracy and response time.

The developer can therefore start the whole support chat on Claude Opus 5.6, then include several of the long diagnostic conversations in the test cases to check the results.